A developer at a credit union keeps hearing that members get stuck halfway through a long online application, and she wants a worked example of letting a support agent look at the page with the member and point out what to fill in. Anthropic's knowledge-work-plugins repository on GitHub holds one. Inside the partner-built Zoom plugin, a Claude plugin for planning, building and debugging Zoom integrations, there is a use-case guide titled Form Completion Assistant with Co-Browsing. Its path is `partner-built/zoom-plugin/skills/general/use-cases/form-completion-assistant.md`. The guide shows how to take customers through complex forms in real time using visual assistance and privacy-protected co-browsing, in which an agent views the customer's form while chosen fields stay hidden. It includes a quick start built around a sample loan application, which she can read as a complete HTML page.